**Review notes on a gateway bootstrap script**

Lena submitted a shell script that prepares `cma-egress`, the egress gateway of self-hosted Claude Managed Agents, on a Kubernetes cluster that Argo CD manages. It runs from the top of the installed release's archive. Its key section:

```bash
(umask 077 && openssl req -x509 -newkey ec -pkeyopt ec_paramgen_curve:P-384 -pkeyopt ec_param_enc:named_curve -nodes -days 825 \
  -subj "/CN=cma-server egress gateway" \
  -addext "basicConstraints=critical,CA:TRUE,pathlen:0" \
  -addext "keyUsage=critical,keyCertSign,cRLSign" \
  -addext "subjectKeyIdentifier=hash" \
  -keyout egress-ca.key -out egress-ca.crt)
kubectl -n cma create secret tls cma-egress-ca --cert=egress-ca.crt --key=egress-ca.key
kubectl -n cma-server create configmap cma-egress-ca --from-file=ca.crt=egress-ca.crt
for ns in cma cma-server; do
  printf %s "$(openssl rand -hex 32)" | kubectl -n "$ns" create secret generic cma-egress-gateway-key --from-file=gateway-key=/dev/stdin
done
```

**Approved.** The certificate authority (CA) command is right: P-384, valid for 825 days, created under `umask 077`. It needs OpenSSL 3.0 or later. The placement is also right, with certificate and key in the `cma` TLS secret and only `ca.crt` in the `cma-server` configmap.

**Must fix: two different keys.** The loop generates a new random value for each namespace. Both `cma-egress-gateway-key` secrets need the same value under `gateway-key`. Run `GATEWAY_KEY=$(openssl rand -hex 32)` once, pipe it to both commands, then `unset GATEWAY_KEY`.

**Must fix: leftover private key.** `egress-ca.key` stays on disk. Whoever holds it can impersonate any website to the sandboxes, so delete it once the cluster objects exist.

**Missing: the image step.** Add this ahead of the CA section, using the deployment's existing variables:

```bash
docker buildx build --platform "$PLATFORM" -f kubernetes/egress/Dockerfile -t "$REGISTRY/cma-egress:$TAG" --push .
```

**Missing: a precondition.** Argo CD's automated sync must be off before the script runs, or it can undo the changes and restart stopped components. It stays off until everything runs again and Argo CD's source matches the deployed state.